Suppose an administrator reads a Claude Tag Bundle to learn what access it grants and sees a name, a description, and instructions, with no access listed. That result is expected, because granted access is left out of this record. The record is the Bundle object, `beta_claude_tag_bundle`, found on `beta/organization/claude_tag/bundles` in the beta Claude Tag API, which only Claude Enterprise organizations can use.